A data migration assistant has a "shrink this conversation" button. It worked until a session included a table copy that reported back later. Now the button returns a 400 error, although the copy finished an hour ago.

The button uses compaction on demand, which is the `compaction` parameter on the Claude Messages API, and that feature is not available with async tools. An async call is first answered with a running result (`status: "running"`) and then gets one or more late results. If `messages` contains either kind, a request that sets `compaction` returns a 400 error. Waiting doesn't help, because the rule holds after every call has ended.

Compaction at a token threshold is supported with async tools. It uses the `compact_20260112` edit, which is distinct from the `compaction` parameter, so the assistant can switch to that edit for these sessions.